**Q: I'm reviewing the sample `/auth` callback in the Zoom plugin's Zoom Apps SDK OAuth reference. How does it handle a forged callback, and what config does it expect?**

The handler in that reference, from the partner-built Zoom plugin in Anthropic's knowledge-work-plugins repository, compares the returned `state` with the session's copy as CSRF protection and rejects a mismatch with HTTP 403:

```javascript
if (state !== req.session.state) {
  return res.status(403).send('Invalid state');
}
```

It reads three environment variables: `ZOOM_APP_CLIENT_ID`, `ZOOM_APP_CLIENT_SECRET` and `ZOOM_APP_REDIRECT_URI`. After the token exchange it saves the tokens with a computed expiry:

```javascript
req.session.tokens = { access_token, refresh_token, expires_at: Date.now() + expires_in * 1000 };
```